Claude Sonnet 5.6 offers the best combination of speed and intelligence, and all five effort levels work on it: `low`, `medium`, `high`, `xhigh` and `max`. The effort parameter sets token spending. Start by setting `medium` explicitly, then test other levels on your own tasks. In Python:

```python
response = client.messages.create(
    model="claude-sonnet-5-6",
    max_tokens=4096,
    messages=[{"role": "user", "content": "Draft unit tests for this function"}],
    output_config={"effort": "medium"},
)
```

At `low`, Claude Sonnet 5.6 uses fewer tokens but checks its work less.